**Model switch (Claude API prompt caching)**

A model switch means sending the next request of a conversation to a different Claude model. On the Claude API, prompt caches are scoped to one model, so the new model cannot read entries that the old one wrote, and the tools, system and messages caches must all be rebuilt. Tool, system prompt and effort changes have cache-preserving forms on supporting models, but a model switch has none. The recommended design for agents is to keep the main loop on a single model and spawn a subagent when a sub-task can run on a cheaper model.